Remote Control is a Claude Code feature for driving your local session from somewhere other than the terminal. You operate the session from claude.ai or from the Claude mobile app, and the session being driven is the local one rather than a fresh cloud session. It is good for steering work that is already in progress while you are away from your desk.